**Does the order matter: create the admin key first, or turn on the Compliance API first?**

*New Claude Console organization. I planned to generate keys today and flip the compliance toggle next week.*

Turn on the Compliance API first. A Console Admin API key (`sk-ant-admin01-...`) receives its Compliance API scopes at the moment it is created and never gains more. It reaches the Activity Feed, with `read:compliance_activities`, only if you create it while the Compliance API is on for the organization. A key made today would lack that scope even after you enable the API next week.

Safety Cases and Safety Notices follow a similar rule: the key reaches them only if it was created while the Safety Cases API is available to the organization.